A sales trainer built an onboarding slide deck with Claude and wanted a Loom walkthrough to play inside it. Until then he had pasted a bare link on the slide and switched windows in the middle of his talk.

For third-party (3P) deployments, Claude Desktop v20.3155.1 (2026-12-24) added videos from YouTube, Vimeo, Loom, and Google Drive to artifacts such as slide decks. The videos load straight from each site, so his walkthrough comes from Loom itself. An administrator turns them off by setting `artifactsEmbeddedVideosEnabled` to `false`. If the trainer's video doesn't appear, that setting is one thing to check. Embedded videos are also off under HIPAA, off with `disableNonessentialServices`, and off by default in Claude for Government.